**I only need Claude to reach my calendar. Someone told me everything has to be installed through a plugin now. Is that right?**

No. You can add an MCP connector on its own, and the same goes for a skill. For calendar access, a single connector (a connection that lets Claude read from and act in an external service) is enough. A plugin is a package that can hold skills, connectors, commands, and agents, and it makes sense when you want several of them installed and shared as one unit. Two common cases are getting everything for one tool in one install and giving people your team's standard setup.